`cma-dispatcher` (anthropics/anthropic-cli), which hands CMA work items to Kubernetes sandbox pods, never gives a second work item to a pod that has already collected one. That pod's worker is either still running the first item or has exited without running another. A new item for the session is left for the pod that follows the suspend of the Sandbox.